The office manager at a small architecture firm was asked whether putting Anthropic's assistant on staff members' Android phones would add a line to the budget. Some employees were on the Team plan, and a partner paid for Pro on her own. Anthropic's announcement of July 16, 2024 addressed this directly: the Claude Android app is free, and it is accessible with all plans, including Pro and Team. The manager could tell both groups that the app itself carried no price and that their existing plans worked with it. Anthropic named Pro and Team as examples, while stating that every plan has access.